Which documentation pages a contact visited is worth noting, because a visit means that the person is researching a specific area. For product logins, the details to check are how often and how recently they happened, since a login indicates an active user. Both instructions appear in the activity signals table of the Contact Signals guide, a reference file that the Common Room plugin for Claude includes in its contact-research skill.